`null` has a defined meaning for two identifier fields in the legacy Usage and Cost API for Claude Console organizations. A `null` `workspace_id` marks usage and costs attributed to the default workspace. A `null` `api_key_id` is what usage from playground in the Claude Console carries, as does usage from the legacy Anthropic Workbench that came before it. That usage isn't associated with an API key, so the field stays `null` even when the report is grouped by API key.